# Pre-Release Security Checklist for MCP Implementors

The Model Context Protocol (MCP) connects LLM applications to external data and tools, and in doing so it enables arbitrary data access and code execution paths. MCP itself cannot enforce its security principles at the protocol level, so the work belongs to implementors. This checklist follows specification version 2026-07-28.

## Implementation guidelines

The five guidelines are stated with "SHOULD" in all capitals, which gives the word its BCP 14 meaning (RFC 2119 and RFC 8174). That formal reading holds only for key words in all capitals.

- [ ] The application has robust consent and authorization flows.
- [ ] Security implications are clearly documented.
- [ ] Appropriate access controls and data protections are in place.
- [ ] Integrations follow security best practices.
- [ ] Feature designs take privacy implications into account.

## User Consent and Control

- [ ] Users explicitly consent to all data access and operations, and they understand them. This is a must.
- [ ] Users retain control over which data is shared and which actions are taken. This is also a must.
- [ ] A clear UI lets users review and authorize activities, which implementors should provide.

## Tool descriptions

A tool is a function that an MCP server offers for the AI model to execute.

- [ ] Annotations and other descriptions of a tool's behavior are treated as untrusted, with one exception: those obtained from a trusted server.